**After I send a base64 PDF once, can later Claude requests leave it out?**

*My script runs thirty different questions against the same product catalog. I believed the first call effectively uploads it.*

Base64 isn't an upload step. The encoded PDF travels inside the Messages API request itself, so each request that needs it carries the data. Your catalog is the case that the Files API is meant for: a PDF you use repeatedly, or one where you want to avoid encoding overhead. Upload it, then point each `document` block at it with `{"type": "file", "file_id": ...}`. Check your platform first, because Amazon Bedrock and Google-managed Claude Models on Google Cloud take base64 sources only, and Microsoft Foundry needs a Hosted on Anthropic deployment for `file_id` sources.